**New to this: I set up a workspace to use External Storage and the API answered `external_storage_not_available`. What does that mean?**

It means this Workspace can't use External Storage, the customer's own storage for retained data and transcript copies. The Claude API's beta Create Workspace endpoint (`POST /v1/organizations/workspaces`) then accepts only `internal` storage, which means no External Storage, and it rejects your request with HTTP 400 and `external_storage_not_available` in `error.details.error_code`.

The error's `message` states why External Storage isn't available, so read it before changing anything. The storage settings are `safeguards_storage` and `transcripts_storage` under `inference_data_privacy`, a field that requires `efs-2026-10-01` in the `anthropic-beta` header.